Improvements of many dozens or hundreds of percentage points in developer productivity were being seen where a few points once counted as a big win. With gains of that size, the cost of getting them becomes part of the question: how many tokens it took, how many hours it took, and what the productive output was. Anthropic's Boris Cherny made this observation about attributing AI gains while interviewing Niklas Gustavsson of Spotify for Office Hours.